**Code review: a cleanup script for Claude Enterprise Plugins**

A developer submitted this bash script, which calls the Delete Plugin endpoint of the Claude API's Plugins API (Claude Enterprise organizations only, excluding those with HIPAA readiness enabled). The file `not_ours.txt` lists the ID of every Plugin that the team's pipeline did not create.

```bash
while read -r PLUGIN_ID; do
  curl https://api.anthropic.com/v1/organizations/plugins/$PLUGIN_ID \
      -X DELETE \
      -H 'anthropic-version: 2026-10-21' \
      -H "Authorization: Bearer $ANTHROPIC_API_KEY"
done < not_ours.txt
```

**The request itself is correct.** The URL, method and headers are right, provided that `ANTHROPIC_API_KEY` is an Admin API key with the `write:plugins` scope.

**Blocking: the selection rule is unsafe.** A Plugin that the pipeline did not create may have been added in claude.ai by a member or an administrator. The endpoint deletes member-owned Plugins as well as organization-owned ones, even when the member has since left, so this list could destroy other people's work permanently.

**Blocking: the loop has no pacing.** The rate limit is 60 requests per minute per organization. Every Plugins API request that creates, changes, or deletes something counts against those same 60, so this script competes with the team's other write jobs.

**Suggestion: use the reversible option where there is doubt.** An organization-owned Plugin can be taken out of use by setting its organization-wide installation setting to `not_available`. Remove or change any group settings at the same time, because they take precedence for the members of those groups.